**Two `reach` tests: basic and stricter**

`reach` summarizes how far a plugin version extends on members' machines and beyond, and a Plugins API security inventory (Claude Enterprise only) can test it at two levels. The basic test flags `remote`, the value for versions that declare, for example, an MCP server or a CLI. The stricter test flags every value except `contained`, which brings in `privileged`, `null` (unclassified) and values introduced later. Either way the job reads a stored value, and for an older version that value can understate the real reach.